**Do I have to critique every experiment on my list separately? I figured Claude only fixes the exact item you complain about.**

One specific critique can reach further than that. In an exercise in Claude Academy's AI Fluency for Scientists (beta), you tell Claude which of five experiments is weakest and what is wrong with it, then ask for recommended improvements to all of them. The course has you notice that Claude improved several experiments, beyond the single one you criticized. Its explanation is that Claude probably tried to generalize your feedback so it could be applied to the others. The request in that exercise does explicitly ask for improvements to all the experiments.